`claude.ai/admin-settings/claude-tag` is where Claude Tag channel managers see the Slack channels assigned to them. On that page, organization and workspace settings are read-only for them. Channel managers are members of the Claude organization who can set up Claude in specific channels without the Owner role, and they're available on the Enterprise plan. Whoever adds a channel manager should tell that person about it.